The proposal-builder skill in Anthropic's Small Business plugin tells Claude to deliver every proposal in two formats, DOCX and PDF, because the customer wants the PDF and the owner sometimes needs to edit. Its other formatting rules are:

- the owner's logo and colors, when available from the template or brand assets
- a price table right-aligned on numbers, with currency formatted as currency
- page numbers and the proposal number in the footer
- the signature block on its own page if the document runs past two pages